Samuel staffs an internal help desk and is writing a walkthrough for new hires who sign in to Microsoft Foundry from Claude Code. He needs to know which screens they will meet after `/login`.

His company uses in-app Entra ID sign-in, and the screens depend on **Entra ID sign-in flow** in the Enterprise Admin Console. If that field is `device-code` or empty, Claude Code displays `Enter this code on the page` along with a code. The developer enters the code on Microsoft's page in the browser. Claude Code next shows `Continue as` with the account that signed in, and asks for confirmation. When Microsoft's token doesn't name the account, the question is `Did your browser just confirm that you approved this sign-in?` instead. Samuel's guide should add that **No, cancel** is preselected, so Enter alone cancels.